Developers who need help migrating a Model Context Protocol (MCP) server after Claude.ai dropped its path-aware authorization server metadata fallback on January 8, 2026, or who have questions about it, are told to open an issue in anthropics/claude-ai-mcp. Those who want to read the current discovery logic are sent elsewhere by the same draft announcement from Anthropic: to `src/mcp/client/auth/utils.py` in modelcontextprotocol/python-sdk, the MCP Python SDK.